**Q: Can I control how API errors are printed in `ant`, separately from successful responses?**

Yes. The `ant` CLI for the Claude API has two global flags for error responses, each mirroring a flag for ordinary output:

- `--format-error` works like `--format`, which chooses an output format (`auto`, `json`, `jsonl`, `yaml`, `pretty`, `raw` or `explore`).
- `--transform-error` works like `--transform`, which filters or reshapes a response with a GJSON path.

That lets one command treat the two outcomes differently. This call prints a successful result as indented JSON and an error response as YAML:

```bash
ant models retrieve --model-id claude-opus-5-6 \
  --format json --format-error yaml
```

To trim an error down to the part you need, pass a GJSON path for it to `--transform-error`.